A developer in a Claude Enterprise organization who wants to list members' Claude Academy course records through the Admin API should ask the primary owner for a key, which the owner creates in claude.ai. Upgrading a key that lacks the needed scope won't work, because an existing key can't gain it, so a new key is required. A key made in a different organization won't work either, as each one reads only its own organization. What to request is an Enterprise Admin API key with the `read:academy` scope.